Moving the Anthropic Python SDK from 0.x to 1.x brings breaking changes and a new minimum Python version, so a developer needs to check both the application code and the interpreter version in use. Before/after code for every breaking change, the Python version now required, and the upgrade command are all collected in one file: `MIGRATION.md` in the `anthropics/anthropic-sdk-python` repository on GitHub.